**Design note: when an agent loop may execute a strict tool call**

Strict tool use is the part of Claude's structured outputs feature that holds a tool's input to its schema. It is enabled by setting `strict: true` on the tool. Our agent executes tool calls from a Claude API response only when `stop_reason` equals `tool_use`, and this note records why the presence of a call is not enough.

One reason is that calls can vanish. If the response stops early, a strict call that doesn't match its schema is left out, and every call after it is left out as well. The remaining list may therefore be only part of what was intended. On a streamed response, the block for the unmatched call can stay open, so the stream reader must not depend on seeing it close.

The other reason is that damaged calls can survive. At a stop sequence, a refusal, or the context window limit, the response can retain a cut-off call as long as it matches the schema. A value within it can be incomplete. A call to send a message, for instance, could pass validation while holding half of the message body. Validating against the schema again would not detect this, whereas the stop reason does.

We also limit which tools are strict. A request with many tools can hit the complexity limits or return `Schema is too complex for compilation.` The first remedy is to reserve strict mode for tools where a schema violation causes real problems and to rely on Claude's natural adherence for simpler ones. Flattening nested structures comes second, and dividing strict tools among separate requests or subagents comes third. For Claude 5.5 and earlier models, reducing optional parameters is a further step.